The Anthropic Software Directory Policy lists materials that developers must provide for Software listed for Claude, such as MCP servers, Skill folders, plugins, and apps. They are verified contact information and support channels for users with product or security concerns; documentation of how the Software works, its intended purpose, and how users can troubleshoot issues; a standard testing account with sample data so that Anthropic can verify full functionality; and at least three working examples of prompts or use cases that demonstrate core functionality.